**Admin permissions from a custom role in Claude Enterprise**

Admin permissions in a Claude Enterprise custom role delegate specific administrative access, such as billing or user management, to a member. They also shape what that member sees in Organization settings: only the sections the permissions cover are shown, and everything else is hidden. Where the member has view access, the pages are read-only and their controls are disabled.